`hooks/hooks.json` is the file in which a Cowork plugin declares its hooks. The component-schemas reference of the create-cowork-plugin skill, part of the cowork-plugin-management plugin in Anthropic's knowledge-work-plugins repository, shows it as a JSON object keyed by event name. Each event holds an array of entries, and each entry has a `matcher` string and a `hooks` array. The reference's example pairs a prompt hook on file writes with a command hook at session start:

```json
{
  "PreToolUse": [
    {
      "matcher": "Write|Edit",
      "hooks": [
        {
          "type": "prompt",
          "prompt": "Check that this file write follows project coding standards. If it violates standards, explain why and block.",
          "timeout": 30
        }
      ]
    }
  ],
  "SessionStart": [
    {
      "matcher": "",
      "hooks": [
        {
          "type": "command",
          "command": "cat ${CLAUDE_PLUGIN_ROOT}/context/project-context.md",
          "timeout": 10
        }
      ]
    }
  ]
}
```